An evaluator at a health insurer has just received an answer about notice periods and thinks it treated one clause too narrowly. She wonders how to record that impression so the people who build the tool can hear it. The Contract Reasoning skill in Anthropic's experimental Claude for Healthcare plugin has a step for this: after it gives an answer, it asks how the answer was. Whatever she says in reply goes, de-identified, into an observations log. The log is stored locally with the skill's other state, by default under `~/.claude/data/healthcare/documents/`, and it is something she can share with the plugin's maintainers. All she has to do is respond in chat when the question comes, explaining which clause she thought was read too narrowly.